Never place protected health information (PHI) in the name of a skill in a Claude Enterprise organization with the unified HIPAA configuration. The Business Associate Agreement (BAA) reaches skill file storage alone, with Skills turned on by an Owner, and excludes whatever actions a skill drives. A similar boundary applies to the endpoint that receives requests from inference hooks: it stays uncovered, although the hooks themselves are covered after an Owner sets them up. Records of chats, local sessions, and cloud sessions are covered in the Compliance API.